**Q: Quick check before I design a schema: voyage-multimodal-3 specs? Mostly wondering about PDF screenshots and whether vector length is adjustable.**

PDF screenshots are supported, but the vector length is not adjustable. Voyage AI's `voyage-multimodal-3` vectorizes interleaved text and content-rich images, including screenshots of PDFs, slides, tables and figures. Its embedding dimension is fixed at 1024, and its context length is 32,000 tokens. Use `multimodal_embed()` to call it instead of `embed()`.

Keep in mind that it is the previous generation of `voyage-multimodal-3.5`. The newer model keeps the 32,000-token context and the 1024 default, offers 256, 512 and 2048 dimensions as well, and includes video support.